**Briefing: The Sentry Connector in the Claude Marketplace**

The Claude marketplace on claude.com carries a listing for a Sentry connector, which a user adds through the "Add to Claude" option on the page. The listing sums up the connector in one line, "Search, query, and debug errors intelligently," and states its purpose as giving access to Sentry context so that applications can be debugged faster.

According to the listing, the connector can do the following:

- It accesses the details of Sentry Issues and Errors.
- It creates projects and queries for project information.
- It triggers a Seer Issue Fix run, which generates a root cause analysis.
- It retrieves solutions.

These capabilities are exposed as tools, the named operations that the connector makes available to Claude. The listing names 20 of them, in this order:

1. `whoami`
2. `find_organizations`
3. `find_teams`
4. `find_projects`
5. `find_issues`
6. `find_releases`
7. `find_tags`
8. `get_issue_details`
9. `get_event_attachment`
10. `update_issue`
11. `find_errors`
12. `find_transactions`
13. `create_team`
14. `create_project`
15. `update_project`
16. `create_dsn`
17. `find_dsns`
18. `analyze_issue_with_seer`
19. `search_docs`
20. `get_doc`

Several names line up with the described capabilities. Issue and error access corresponds to names such as `get_issue_details` and `find_errors`, project work to `create_project` and `find_projects`, and the Seer run to `analyze_issue_with_seer`.